Directory resource URIs in SEP-2640, the Model Context Protocol (MCP) Skills Extension (Final, created 2026-04-23), carry no trailing slash. A directory resource is a resource with `mimeType` `inode/directory`, and the templates folder of a skill is written `skill://pdf-processing/templates`. Such resources are not required to show up in `resources/list`. A client can address one by its URI regardless of whether the server listed it.